**I installed the Voyage AI Python library ages ago. I assume any version works with the new key I made in MongoDB Atlas?**

Not any version. A model API key from MongoDB Atlas requires release 0.3.7 or later of the `voyageai` Python package, so an older installation needs an upgrade first. The same command handles both a fresh install and an upgrade:

```bash
pip install -U voyageai
```

Once you are on 0.3.7 or newer, put the Atlas key in the `VOYAGE_API_KEY` environment variable and create a client, which reads the variable for you:

```python
import voyageai

vo = voyageai.Client()
```

From there, `vo.embed()` turns your texts into embedding vectors with a Voyage AI model such as `voyage-4`.